Two Zoom endpoints and one generated value carry a browser demo from button click to token exchange. A click on **Connect Zoom User** prompts the backend to hand back `https://zoom.us/oauth/authorize` with a `state` it has generated, and the browser moves on to Zoom's consent screen. The callback route checks that `state` and trades the `code` at `https://zoom.us/oauth/token`. These steps form part of the in-app web flow that the partner-built Zoom plugin's OAuth setup example recommends for the Zoom Team Chat API.